**Who writes the text sent to Wolfram Alpha**

The text that reaches Wolfram Alpha does not always match what the user typed. In the April 3, 2024 Claude Cookbook recipe, built on the Python `anthropic` SDK with `claude-haiku-5-5` configured, Claude chose the wording for each lookup. A question about the Earth–Mars distance went through word for word, as "What is the distance between Earth and Mars?". The request "Calculate the square root of 1764." became a shorter phrase. Claude placed its chosen wording in `search_query`, the input field of the custom `wolfram_alpha` tool.

```json
{
  "search_query": "square root of 1764"
}
```